Tool use, the Claude feature in which Claude requests a tool and the client runs it and returns the result, became generally available on May 30, 2024. Claude 3.5 Sonnet followed as a separate release and became generally available on June 20, 2024. The feature and the model did not share a launch date, and tool use came first.